Ben Smith, VP of Engineering at the cybersecurity company Stairwell, said in Anthropic's case study: "We used to produce a list of results that only an expert in security with 20 years of experience could understand. But anyone else would need training and time to digest." About using Claude to summarize that technical data, he added: "It's not about saving time but making the tool accessible to a wider audience."